Two lawyers at the same software company compare notes. One is buying a transcription service whose contract lets the vendor improve its models with customer recordings; the other is selling the company's own platform and wants a similar clause. The saas-msa-review skill in Anthropic's claude-for-legal commercial-legal plugin handles this as the explicit grant step: does the contract explicitly let the vendor use Customer Data, Customer Content or Usage Data for AI training, model improvement or ML development?

Its view depends on the side. For the purchasing side, the skill says the answer is usually no, because the customer would be subsidizing the vendor's product and possibly leaking competitive information. For the sales side, the grant is "revenue if you get it, reputation risk if you abuse it." The skill has Claude determine the company's side first and apply the matching playbook.